The shared file `absent-is-not-zero.md` in Anthropic's Claude for Manufacturing plugin lists three ways that different systems record time. Some use local plant time, some use UTC, and some are naive, meaning their timestamps carry no time zone at all. The file draws a consequence from this: two systems "can describe the same event an hour apart and neither is wrong about its own clock."